An API that appears in the native Zoom Video SDK docs may seem to be absent when a developer works in Unity. Finding it in the native docs is not enough; the developer should check that the Unity wrapper reference lists it too. Where the wrapper leaves a feature unsupported, the app should be given fallback logic. Both steps come from "Unity Common Issues", the troubleshooting guide in the Video SDK skill of the Zoom plugin for Claude, published in Anthropic's `knowledge-work-plugins` repository.